An administrator who wants Claude active only in approved Slack channels, or who wants its Slack configuration tracked in version control or managed with Terraform, should reach for the Claude Tag API. The same API fits auditing settings and scripting which tools a channel gets. It manages Claude Tag, where Claude replies to Slack mentions in threads, and is a Claude Enterprise-only beta. Certain steps are still done in claude.ai, for example linking a Slack workspace.